**Nobody is around to accept a trust dialog in our CI pipeline. How do we get `claude ultrareview` to run there, and is there any risk?**

Append `--trust-workspace`, which tells Claude Code to trust the folder for that run only:

```bash
claude ultrareview --trust-workspace
```

The flag is meant for scripts and CI jobs, and `claude ultrareview` accepts it from Claude Code v2.1.309.

There is a real risk. Once the folder is trusted, git and Claude Code can run programs named in the folder's git configuration and project settings. Add the flag only when you trust the code in that folder. If the job reviews a pull request whose code you don't trust, run the review from a branch you do trust.